**Someone on my team is nervous: she once asked Claude about something personal at work. Will that show up with her name in a smart report?**

A conversation that Claude identifies as personal won't appear with her name. In smart reports on Claude Enterprise, sessions that Claude identifies as involving restricted topics, a category that includes personal conversations, are used for aggregate analysis only and carry no summary. Personal conversations get extra protection: the report includes neither the individual sessions nor names for them. The reports also aren't designed for evaluating individual performance or making employment decisions and should not be used that way.